**Do I need TR or CourtListener to use reg-feed-watcher?**

Neither is required. The reg-feed-watcher skill in the regulatory-legal plugin of Anthropic's claude-for-legal repository names requiring TR or CourtListener as something it does not do, and states the principle this way: "Free feeds are the baseline; paid feeds add depth." The free tier is present in every installation and includes the Federal Register API along with direct regulator RSS feeds listed in the plugin's CLAUDE.md configuration file. Further feed tiers are additive, so Claude is told to use them if they are configured and to skip them if they are not.